**HMAC as the callback authentication mechanism in MCP Events**

HMAC signing is the only mechanism that the MCP Events extension (SEP-3415, created 2026-10-05) defines for authenticating an MCP server to a webhook callback endpoint. The choice matches the dominant pattern for product webhooks: Stripe, GitHub, Slack and Twilio all authenticate deliveries with HMAC alone. It also limits the server's credential surface to a single secret per subscription. The extension offers no way to pass through bearer tokens, perform an OAuth client-credentials grant or attach OIDC identity tokens on the tenant's behalf.